**Q: If conflicts haven't been run, what's the difference between the first two options that `/matter-intake` offers?**

One pauses the intake and the other lets it continue. When the conflicts status is `not-run`, Path 1 of the `/matter-intake` skill in Anthropic's litigation-legal plugin has you run conflicts now. The intake pauses until you return with `status: cleared`, or `status: waived` with a rationale. Path 2 marks conflicts pending and captures who is running them, when they are expected to return and which entities they are checking. The intake then proceeds with `conflicts.status: pending` on the matter row. Path 2 is allowed only when the Conflicts clearance section of your practice profile, the plugin's `CLAUDE.md`, declares parallel intake acceptable.